Claude Sonnet 5.6, Claude Sonnet 5.5 and Claude Haiku 5.5 are the only Sonnet and Haiku models listed for task budgets, a Messages API beta that provides an advisory token total for an agentic loop. The Opus family has five entries on the Claude API: Claude Opus 5.6, Claude Opus 5.5, Claude Opus 5, Claude Opus 4.8 and Claude Opus 4.7. Opus coverage is smaller on Microsoft Foundry (hosted on Azure), which omits versions 5.6 and 4.7.